**How to read every version of a Plugin with curl**

These steps use List Plugin Versions in the Claude Plugins API, which is available to Claude Enterprise organizations only (not Claude Platform/Claude Console organizations, and not organizations with HIPAA readiness enabled).

1. Send the first request, with the Plugin's ID in `$PLUGIN_ID` and your key in `$ANTHROPIC_API_KEY`:

```bash
curl https://api.anthropic.com/v1/organizations/plugins/$PLUGIN_ID/versions \
    -H 'anthropic-version: 2026-10-21' \
    -H "Authorization: Bearer $ANTHROPIC_API_KEY"
```

The header `anthropic-beta: ce-plugins-2026-09-01` is optional here. The endpoint accepts it, but when you leave it out, as above, `anthropic-version` becomes mandatory.

2. Choose a page size. Without a `limit` query parameter you get 20 items per page. Any value from 1 to 1000 is allowed.

3. Look at `next_page` in the response. It is either a string token or null. When it is a string, pass it back as the `page` query parameter, which holds at most 2048 characters:

```bash
curl "https://api.anthropic.com/v1/organizations/plugins/$PLUGIN_ID/versions?limit=1000&page=$NEXT_PAGE" \
    -H 'anthropic-version: 2026-10-21' \
    -H "Authorization: Bearer $ANTHROPIC_API_KEY"
```

4. Repeat step 3 until `next_page` is null.

5. Pace the loop. The endpoint allows 300 requests per minute, counted for the organization in which the key was created, or for the parent organization when the key has no organization of its own. All Plugins API `GET` and validation requests draw on that same allowance, so a larger `limit` leaves more of it for other calls.